A developer at a small game studio is building a Windows app in C++ on top of Zoom video sessions. The SDK can draw video straight into her window, but she wants the pixels themselves so that she can change them before anyone sees them.

The `video-sdk/windows` skill in the partner-built Zoom plugin (anthropics/knowledge-work-plugins) describes two ways to render video in the Zoom Video SDK for Windows. The Canvas API, recommended for most use cases, has the SDK render directly to a window handle with no YUV conversion. The Raw Data Pipe is the advanced alternative: the application receives raw YUV420 frames and handles rendering itself. The skill calls it best for custom video processing, effects, recording and computer vision.

For her app, that means writing a delegate class that receives each frame, converting the YUV420 data to RGB, and drawing the result into the window with her own code.